On the sprint board of a database-migration startup sits a ticket: "Build reviewer agent." The worry behind it is that an agent which has just reasoned its way to a schema change will tend to approve its own choices.

With outcomes in Claude Managed Agents (beta), the ticket can be closed unbuilt. An outcome is a description of the desired result plus a required rubric, a markdown document of scoring criteria. When the outcome is defined with a `user.define_outcome` event, the harness that runs the session automatically provisions a grader to evaluate the work against that rubric. The developer does not set the grader up.

Independence is part of the design. The grader uses a context window separate from the main agent's, so that the agent's implementation choices do not sway the evaluation. The team's remaining job is writing criteria, such as "Each migration has a matching rollback script."